Tomasz builds an MCP server for a chain of climbing gyms and is sketching how Claude will authenticate to it. His design has Anthropic keep the client credentials for the connection, and his rollout plan is to email gym managers a server address to paste into Claude.

Those two choices conflict. A server added to Claude by URL is a custom connector, and Anthropic-held client credentials are not available to custom connectors. They are available to directory connectors, which are MCP servers listed in Anthropic's directory after Anthropic's review.

Both kinds of connector run on the same MCP infrastructure, but this Anthropic-side feature depends on being listed. Tomasz can keep his credential design by submitting the server through the directory submission form, or he can stay with URL distribution and plan authentication that doesn't rely on credentials held by Anthropic.